`onProcessed(event.id, event.processed_at)` is the application callback to run whenever a Claude Managed Agents event arrives with `processed_at` populated, including the first time that event is seen. Its counterpart `onQueued(event.id)` runs when the field is null. Together they drive pending and acknowledged UI state, as in this TypeScript loop over the session's event stream:

```ts
for await (const event of stream) {
  if (event.type === 'user.message') {
    if (event.processed_at == null) onQueued(event.id)
    else onProcessed(event.id, event.processed_at)
  }
}
```

Logic that demands a `null` sighting first never clears `user.define_outcome`, `user.custom_tool_result` or `user.tool_result`.